A developer building a math tutoring app wants students to see how Claude worked through a problem. The Claude API response contains a thinking block, the content block that carries Claude's reasoning, but its text field comes back empty on every request. The "show your work" panel stays blank.

The likely cause is the `display` setting inside the `thinking` parameter. Many Claude models default to `"omitted"`, and in that mode each thinking block is returned with a signature and no text. To get readable text, the request sets `display` to `"summarized"` in the `thinking` object, next to the fields already there:

```json
"display": "summarized"
```

With that value the tutoring app receives a summary of the reasoning to put in its panel. Because the default depends on the model, setting `display` explicitly is the first thing to try when the thinking field is empty.